Which requests do the data handling terms for Claude's webpage and PDF retrieval describe? The terms rule out HIPAA eligibility and grant zero data retention (ZDR) eligibility, limited by restrictions on Covered Models and by a default exclusion from Legacy ZDR and EFS ZDR for versions starting at `web_fetch_20260209`. They apply to Messages API calls that include the web fetch tool, that is, `/v1/messages` used with `web_fetch` in the request's `tools`.